**Finding the reason behind an edited-turn error**

Knowing that a modified conversation drew a 400 error from Claude Opus 5.6 is only half of a diagnosis, and a developer redesigning the history handling will also want the cause. When the failing request both changed earlier turns and returned the model's thinking blocks, the explanation is published at https://platform.claude.com/docs/en/build-with-claude/preserved-thinking. Claude Platform titles that page "Preserved thinking."